**Freedom-to-operate triage in the ip-legal plugin**

Anthropic's claude-for-legal GitHub repository includes the IP Counsel plugin, `ip-legal`, and one of its skills is `fto-triage`. FTO stands for freedom to operate. The skill describes its own work as "a structured first look at potentially blocking patents, not an FTO opinion."

Three situations call for it. A product, process or feature may be under evaluation for blocking patents. Someone may ask whether anything stops a launch. Or a team may want a claim-chart first pass against the most plausible patents before patent counsel reviews them.

The skill separates this triage from a formal opinion. In its account, an FTO opinion is a professional legal judgment, usually by registered patent counsel, that rests on a comprehensive search, full claim construction and an element-by-element infringement analysis against each claim of each relevant patent. A triage result of "no obvious blocking patents" therefore means only that the triage didn't find one. It does not establish that the product is clear.

Two instructions follow from this. First, the skill tells Claude never to conclude that a product is clear to launch. Where there is uncertainty, the instruction is to flag it, and patent counsel decides. Second, every output must open with the disclaimer "This is not a freedom-to-operate opinion." The skill calls this the loudest guardrail in the plugin and says not to drop it or soften it. The disclaimer explains that the decision to launch, make, use, sell or import is a business decision informed by a formal FTO study and counsel's judgment, and that a registered patent attorney or agent evaluates before anyone relies on the triage for a product decision.